Claude Fable 5.2 and Claude Mythos 5.2 are priced at $8 input and $40 output per million tokens, with Moderate comparative latency. Claude Opus 5.6 costs $4 / $20 and is also Moderate. Claude Sonnet 5.6 costs $2 / $10 and is Fast. Claude Haiku 5.5 starts from $0.10 / $0.50 and is Fastest. Each of the five offers a 1M-token context window and 128K max output on the synchronous Messages API. The latency labels are relative to the current lineup, and real latency depends on prompt length, output length and thinking effort.